Someone on a support team reports that an agent behaved oddly between 9:00 and 10:00. The on-call engineer has been downloading the whole session history and discarding everything outside that hour in a script.

The beta List Events endpoint for Managed Agents sessions in the Claude API can narrow the time range itself, with four optional date-time query parameters:

- `created_at[gt]`: after the time, exclusive
- `created_at[gte]`: at or after the time, inclusive
- `created_at[lt]`: before the time, exclusive
- `created_at[lte]`: at or before the time, inclusive

```
GET /v1/sessions/{session_id}/events?created_at[gte]=2026-03-02T09:00:00Z&created_at[lt]=2026-03-02T10:00:00Z
```

This request includes an event at exactly 9:00 and excludes one at exactly 10:00. The names can mislead: although they start with `created_at`, all four are compared against each event's `processed_at` value.